Recovering from interruptions is part of what a customer mobile app using the native Zoom Contact Center SDK is meant to do, and for video the app handles disconnect/rejoin links. Once the flow ends, it releases the resources of the service it initialized earlier. Those are the final two of five steps in "Mobile Chat and Video with Native SDK", a scenario in the Zoom plugin's contact-center skill in Anthropic's knowledge-work-plugins GitHub repository.